**Q: I build my own `httpx.Timeout` and pass it to the Anthropic client. I assume the Python SDK still runs on httpx, so that survives the upgrade from 0.x to v1?**

That assumption no longer holds. Version 1 of the Anthropic Python SDK is built on `httpx2`, an API-compatible fork of `httpx` maintained by the Pydantic team. Objects that you pass to the SDK must now come from `httpx2`, and code that inspects objects returned by the SDK has to switch too. Aliasing the import is the simplest edit:

```python
import httpx2 as httpx
from anthropic import Anthropic

client = Anthropic(timeout=httpx.Timeout(60.0, connect=5.0))
```

Alternatively, write `import httpx2` and rename the references. Type annotations change from `httpx.X` to `httpx2.X`. Code that passes only plain values such as `timeout=30.0` likely needs no edit, although tracing and mocking tools that hook `httpx` are an exception.